Gateway sign-in through an identity provider (IdP) in Claude Desktop on 3P can run in the system browser (`browser`, the default) or through the operating system's Microsoft Entra broker (`broker`). The pair `inferenceIdpAuthFlow` and `inferenceIdpOidc` is the recommended replacement for this choice, but only after all desktops in the fleet run a release that reads both keys. The deprecated key, which still works and has no end date, is `inferenceGatewayOidcAuthFlow`, introduced in version 1.25927.0.